Viktor, an identity administrator, generated a key in Okta and copied the result, a block of JSON in curly braces, into the form that connects Claude to an internal API. The form accepted the text without complaint, and then saving failed.

Identity providers such as Okta export a private key as a JWK, a JSON object, by default. In a Claude Tag custom connector with the **OAuth 2.0 JWT bearer** credential type, the **Private key (PEM)** field needs a PEM-encoded RSA private key without a passphrase. Viktor has to convert the JWK to PEM before pasting it. The converted key begins with `---BEGIN PRIVATE KEY---` or `---BEGIN RSA PRIVATE KEY---`.

No warning appeared earlier because the form doesn't check the key's format. Three kinds of key fail only on save: a JWK pasted as-is, a PEM-encoded key that isn't RSA, and a key with a passphrase.